A contributor to Anthropic's Claude for Legal project who wants to pass along material they did not originally create has a defined route. The material goes to Anthropic, PBC apart from any of the contributor's own Contributions. It comes with complete details of its origin and of every license or other restriction the contributor personally knows about; related patents, trademarks, and license agreements count, though restrictions are not limited to those. It also carries a conspicuous mark. These conditions are set by section 7, Third-Party Work, in version 2.2 of the project's Individual Contributor License Agreement.